Under `mcpFileUploadsEnabled`, the Claude Desktop on 3P (third-party) key that lets Claude send a session's files to managed MCP servers, recent versions ask before Claude's first file to each server. After that, tool policy and permission mode decide. Local Code sessions ask about files outside their folders, except in Bypass permissions. To stop people saving Claude's files to Google Drive, an administrator blocks `*create_file`.